Ten minutes of setup yields a working practice profile, and a month of use yields one that reads as if the user wrote it; that is the claim made to new users of Anthropic's commercial-legal plugin. Improvement comes partly from noticing when a skill's output feels off, which usually points to a position that needs tuning. It also comes from plain requests: "change my escalation threshold to Y" or "update my playbook to prefer X" leads the relevant skill to write the edit. The note appears in the plugin's `cold-start-interview` skill in claude-for-legal.